**Decision guide: matching a task to the FullEnrich plugin**

These questions compare a task with what the Claude marketplace listing for the FullEnrich plugin describes.

**Do you need to find people and their contact details?** According to the listing, FullEnrich finds prospects and enriches verified emails and phone numbers. The listing names its method waterfall enrichment and puts the number of data providers behind it at 25+.

**Will an AI agent do the work?** The plugin is described as being for AI agents, to which it provides FullEnrich search, enrichment and export through MCP, the Model Context Protocol.

**What format should the output take?** Results can be exported, and the two formats listed are CSV and JSON.

**Is there a guided skill for the task?** FullEnrich comes with 9 guided skills. If you are building or filling in a list of contacts, look at the prospecting, CSV enrichment and lookalikes skills. For contacting or meeting people, the listing names outreach, sequences and meeting prep. Talent sourcing and org charts are also covered.

**Does the task involve a CRM, meaning a customer relationship management system?** The remaining area the skills cover is CRM orchestration, which is optional. It orchestrates a separately connected CRM MCP, so using it depends on making that connection in addition to the FullEnrich plugin.